Commands in Claude Tag, which is Claude working in a Slack workspace, are exact words that start with `!` and run a fixed action. They differ from ordinary requests, which you phrase in your own words as a task for Claude. One example is `!restart`, the command to use for a stuck session. Because a command is an exact word, type it precisely as written.